Redacting sensitive details before sending text to an AI model introduced errors and lowered interaction quality at ASAPP, the contact center AI company, while it relied on its initial foundational AI provider. The stated cause was that altered text made correct reasoning and appropriate replies harder for the AI. This account appears in Anthropic's ASAPP case study and comes from the company's Senior Director of Data Science, Michael Griffiths.